IT teams and admins who look after Claude Enterprise or API accounts gained a new option on November 5, 2026. On that date Anthropic's Claude changelog announced a beta that moves identity administration up to the parent organization, the level that stands for a whole company across its Claude organizations. The name of that beta release is centralized management, and it is reached at admin.claude.com.